Stock at a secondhand bookshop turns over daily, and its Claude-powered recommender searches the shop's live index before answering. The developer plans to write test cases now and think about the index later.

That order should be reversed. When a Claude flow depends on live external state, such as a database, a search index or a customer's private documents, a reproducible eval needs fixtures (fixed copies of the data) or a test instance. Otherwise a title expected in one run may be sold by the next. Whether fixtures or a test instance exist shapes everything downstream, so the dependency is noted at the start, while pinning down the flow and reading its entry point. The developer's first task is to find out whether the shop has a test index or a frozen copy of the catalog to search.